**The proxy wants a token addressed to itself**

Anselm secured his insurance team's LLM gateway so that it accepts only tokens issued for the gateway's own API in Microsoft Entra ID. Users log in successfully, but the gateway refuses what the desktop app sends.

The cause is the default in Claude Desktop on third-party (3P). In the `inferenceGatewayOidc` object, `bearerTokenType` defaults to `id_token`, whose audience (`aud`) is `clientId`. A gateway, proxy or server that validates as an OAuth resource server needs `access_token`, and that server must be the token's audience. In access-token mode Anselm adds the server's API scope to `scopes`. With Entra ID, the scopes decide the audience:

```
bearerTokenType: "access_token"
scopes: "api://<server-app-id>/.default"
```

`inferenceGatewayOidc` is deprecated in favor of `inferenceIdpOidc` with `inferenceCredentialKind: "external-idp"`, but it keeps working and no end date has been set.